Google Business Profile reviews that still lack an owner reply can be found and answered from Claude. The Windsor.ai for Local Business plugin, listed in the Claude marketplace, locates those reviews, writes draft responses and publishes them once the user has given approval. The command in the plugin that does this is `/review-replies`.